Declaring a workspace and a service account in Terraform leaves one step: giving the account a role inside that workspace. On the Claude API, the membership is its own resource, with `workspace_id = anthropic_workspace.research.id` pointing at the workspace, `service_account_id = anthropic_service_account.ci.id` pointing at the account, and `workspace_role = "workspace_developer"` setting the developer role. In the Anthropic Terraform provider, this resource type is `anthropic_workspace_service_account`.